**Worked example: a breach notice to a customer**

Suppose in-house counsel needs a breach-and-cure letter to a customer called Acme and runs `/demand-intake`, the pre-drafting skill in the litigation-legal plugin of Anthropic's claude-for-legal repository.

*Does the strategic block apply?* It does, twice over. `breach-cure` is one of the four triggering types, with `cease-desist`, `employment-separation` and `preservation`, and a counterparty that the practice CLAUDE.md landscape treats as a customer, competitor or frequent adversary is another trigger. One condition is enough; a dollar value at or above the medium-severity band in the risk calibration, or the `--full` flag, would also do.

*Leverage.* Counsel is asked where negotiating power comes from (contractual rights, facts, reputation, commercial position) and what follows a refusal: litigation, going public, or accepting less. The question then turns to Acme's best alternative, since the skill regards a demand as weak when the recipient doesn't expect a lawsuit.

*Tone.* Counsel picked aggressive. If that seems stronger than the facts warrant, Claude is told to probe the trade-off, as it would for a tone that seems too weak. An aggressive tone burns the relationship, the skill notes, and `measured` is usually right when the sender wants to keep the business but must protect its legal position.

*Protection.* Should the letter qualify for settlement-communication protection, the draft will carry the marker and be built so that its substance, a discussion of compromise, supports that posture. The skill calls the marker belt-and-suspenders, because protection comes from conduct and context, not merely from a label.

*Saving.* The slug follows `[type]-[counterparty-short]-[yyyy-mm]`, here perhaps `breach-cure-acme-2026-03`. After a uniqueness check in `~/.claude/plugins/config/claude-for-legal/litigation-legal/demand-letters/`, the intake goes to `[slug]/intake.md` there.